**Q: What phrases trigger the deal-sourcing skill?**

The skill's description in anthropics/financial-services lists five trigger phrases, which are the kinds of wording meant to bring this private equity skill into play:

- "find companies"
- "source deals"
- "draft founder email"
- "check if we've seen this company"
- "outreach to founder"

They line up with the work the deal-sourcing skill covers. The first two concern discovering targets, "check if we've seen this company" concerns looking for an existing relationship, and the two that mention a founder concern outreach emails. The skill ships in the repository's private-equity vertical plugin, published by Anthropic.